A yoga instructor has one slightly grainy phone selfie and wants a short promo video in which she talks to the camera. The second segment needs a side view, and she worries that an AI-altered photo will come back glossy and fake.

The UGC video pipeline in the QuickDesign skill (the quickdesign plugin in anthropics/claude-plugins-community) produces talking-avatar videos and uses the image model nano-banana-2 to edit reference images. It tells Claude to write those prompts with edit-style verbs, where `@Image1` is the label for the reference image:

```
Edit @Image1: ...
```

The form to avoid is compose-style:

```
Compose a vertical 9:16 frame...
```

According to the pipeline, the compose form makes nano-banana-2 regenerate a fresh AI-look image, which loses the avatar's lighting, grain and lo-fi authenticity. Those are the qualities the instructor wants to keep from her selfie.